**How to get a customer-facing corrective action pack from root-cause-capa**

In Anthropic's Claude for Manufacturing plugin, the `root-cause-capa` skill drafts an 8D, the eight-discipline corrective action report, and can derive a customer version from it. The skill's instructions set out this path.

1. **Check the NCR first.** The nonconformance record (NCR) that started the investigation has an `approval_state`. Unless it reads `approved`, the skill blocks the 8D, the customer pack and the redaction diff. Evidence-gathering can continue as a draft investigation, since it does not depend on the NCR's sign-off.
2. **Know what has to come out.** The internal 8D contains cost data, the names of other customers, supplier identity and internal process detail. None of these may reach the customer.
3. **Review the redaction as a diff.** Claude is told to show the removals as a reviewable diff and never to filter silently. The quality owner approves that diff.
4. **Leave any recurrence in.** Deleting the fact that the problem happened before counts as misrepresentation rather than redaction.
5. **Expect every removal request to be logged.** The diff records who asked, what they wanted removed and, where the request was refused, the refusal and its reason. When the pack is still blocked and no diff exists, Claude emits a "Pending redaction log" carrying the same entry, so the request and refusal are on record before the diff is built.
6. **Send it yourself.** The skill drafts the pack and hands it to a person; it never sends it. Review of the redaction diff is the closing gate of the plugin's Chain 2.

The investigation writes nothing back to any system of record, and filing the 8D is the quality owner's job.